When one subagent in a Claude Managed Agents multiagent session (beta) needs stopping and the interrupt should not go to the whole session, the event has to identify that subagent's thread. The client does this by adding the thread's ID to a `user.interrupt` event in the `session_thread_id` field. With the Python SDK, where `target` is that ID:

```python
event = {"type": "user.interrupt", "session_thread_id": target}
client.beta.sessions.events.send(session.id, events=[event])
```